**I maintain a Claude Code marketplace, and one plugin already ships its own `.claude-plugin/plugin.json`. I want to give it an MCP server. Do I add `mcpServers` to the marketplace entry?**

Put it in `plugin.json`. Once a fetched plugin has its own `.claude-plugin/plugin.json`, that file is the manifest, and `mcpServers`, `lspServers`, `userConfig`, and `channels` belong there instead of in the `marketplace.json` entry. The entry fields that the `strict` setting either combines with the manifest or rejects as a conflict are the six component fields: `commands`, `agents`, `skills`, `hooks`, `outputStyles`, and `themes`. Writing `mcpServers` and those three companions on the entry is the approach for a plugin without any `plugin.json`, because in that case the entry itself acts as the manifest.